**Q: I'm a Max subscriber on Claude Code 2.1.68. What effort level does Opus 4.6 start on, and how do I get more effort for one hard question?**

Claude Code 2.1.68 made Opus 4.6 default to medium effort for Max and Team subscribers. The Claude Code changelog says medium effort works well for most tasks and calls it "the sweet spot between speed and thoroughness." You can change the setting anytime with the `/model` command.

For a single hard question, the same 2.1.68 release re-introduced the "ultrathink" keyword, which enables high effort for the next turn. So `/model` is the way to change the effort setting, and "ultrathink" raises effort to high for the next turn.